An outside lawyer advising a logistics client compared three regulatory documents against the client's policies. One report ran long and detailed, while two were a single paragraph, and she wonders why.

The difference comes from how the `policy-diff` skill, in the regulatory-legal plugin of Anthropic's claude-for-legal repository, branches on its input. The full per-requirement analysis is reserved for the gap branch: a final rule or NPRM (notice of proposed rulemaking) with at least one gap against the target policy. In the skill's words, "The detailed diff format is for diffs that actually find gaps."

The other two branches stay short. A pre-rule ANPR or RFI, which imposes no requirements, gets one paragraph on future exposure. A final rule or NPRM with no gap on any requirement gets one paragraph pointing to the policies it actually touches.